**Q: Reviewing `daytona_webhook.py` from claude-quickstarts. My understanding is that it won't spin up a second sandbox for a session that already has one running. True? And what else does it check?**

True: a started Daytona sandbox labelled with the session ID is reused.

As for checks, the app in the anthropics/claude-quickstarts Daytona demo exposes one route, `POST /`. An incoming request faces a 1 MiB body cap and then a signature check. Only after those does the SDK poller drain the self-hosted environment's work queue. During the drain, the app skips any work item whose environment is wrong or whose ID has the wrong shape.